On a ferry operator's kiosk, the question "When is the next boat?" stopped producing a departure time after a timetable function was added. The kiosk code treats every reply from Claude as a finished answer.

The field to check in the Messages API response is `stop_reason`. A value of `"tool_use"` means Claude wants client tools run, which are tools that execute in the developer's application. Such a response holds one or more `tool_use` blocks, and each one gives the tool's `name`, its arguments in `input`, and an `id`. With the Python SDK, where `response` came from `client.messages.create`:

```python
if response.stop_reason == "tool_use":
    for block in response.content:
        if block.type == "tool_use":
            print(block.id, block.name, block.input)
```

The kiosk runs the timetable lookup for each block and returns the output in a `tool_result` whose `tool_use_id` repeats that `id`.